**Questions and answers on the Retool plugin for Claude**

*Where is the plugin listed, and how is it described?*
Its page in the Claude marketplace is claude.com/marketplace/plugins/retool, where Retool is presented as a plugin under the line "Build production apps and manage Retool with AI agents."

*How many tools does it list?*
There are 23. All of them share the `retool_` prefix, and they span users, user invites, apps, workflows, resources, environments, folders and the organization.

*Which tools deal with workflows?*
Three do: `retool_list_workflows`, `retool_get_workflow` and `retool_delete_workflow`. The workflow group therefore has a list tool, a get tool and a delete tool, and these are the only three of the 23 names that mention workflows.

*What covers folders?*
Folders have a pair of tools, `retool_list_folders` and `retool_get_folder`.

*Are environments treated the same way?*
Yes, the naming is parallel. The plugin lists `retool_list_environments` and `retool_get_environment`.

*Is there a tool for the organization?*
One tool, `retool_get_organization`, refers to it. Unlike folders, environments and workflows, the organization has no list tool in the plugin.

*How do these groups fit into the total?*
The three workflow tools and the five tools for folders, environments and the organization make up eight of the 23. The other 15 belong to resources, apps, users and user invites.